A team running Claude Models on Google Cloud can cache prompt prefixes whether its setup is Anthropic managed or Google managed. The same holds on Amazon Bedrock, Amazon Bedrock (bedrock-runtime), Claude Platform on AWS, Microsoft Foundry and the Claude API itself. On each of these platforms, the feature that lowers processing time and cost for repeated prefixes has stable status, and its name is prompt caching.